Seven years seems too long to keep review files, so a developer at a camping-gear rental service starts adding his own expiry rule in AWS. The bucket is customer-held Amazon S3 storage for Enterprise Frontier Safeguards (EFS) on Claude Platform, where lifecycle rules must stay as written. An added expiry rule, or a missing required one, fails the Claude Console's "Test setup" or a later check.

The Terraform file has eleven rules. Eight have fixed settings. Only the three for transcripts and review files take day counts from variables, `transcripts_expiry_days` and `review_expiry_days`.

He should reapply with the same region and values, adding `-var "review_expiry_days=<days>"` (1 to 9999, default 2555). The number should be at least 8 days longer than the time to respond to a case, and lowering it can expire files already stored. `transcripts_expiry_days` keeps its default of 28 unless Anthropic gives another number.